The Ocean Depths theme file in Anthropic's theme-factory skill ends with a "Best Used For" heading that names four kinds of material: "Corporate presentations, financial reports, professional consulting decks, trust-building content." This recommendation is the file's own. It is found at `skills/theme-factory/themes/ocean-depths.md` in the anthropics/skills repository on GitHub, which also describes the theme as a professional and calming maritime one.